**How to start an admin session with the `ant` CLI**

The `ant` CLI can run organization commands for Claude Platform's Admin API. Before you begin, confirm two things: your `ant` is the latest version, and you hold the admin role, which signing in with the `org:admin` scope requires. Such a session reaches across your organization, whereas a usual sign-in is confined to one workspace.

Open a shell that you reserve for administration, since these commands alter environment variables:

```bash
ant profile list

unset ANTHROPIC_API_KEY

ant auth login --profile admin --admin
export ANTHROPIC_AUTH_TOKEN=$(ant auth print-credentials \
  --profile admin --access-token)
```

1. `ant profile list` shows your profiles, the named sign-ins that the CLI stores, with an asterisk beside the active one. Write that name down so you can return to it.
2. Unsetting `ANTHROPIC_API_KEY` matters because the SDK and the CLI choose the key over the token for as long as that variable is set.
3. The login uses a separate profile named `admin`. Its `--admin` flag keeps the scopes a sign-in normally requests and adds `org:admin`.
4. The `export` places the access token in `ANTHROPIC_AUTH_TOKEN`. From then on, the SDK and `ant` in this shell send it with every call, no matter which profile is active.

Now run an organization command, for example to see your members:

```bash
ant organization:users list
```

One effect leaks outside this shell. The login made `admin` the active profile, and your other shells use it too. Clients in them that rely on the active profile, `ant` among them, can act as an admin until you switch back.